Owen, the only engineer at a small translation agency, needs to turn on a workload identity federation rule for one workspace, once, and would rather use his terminal than write a program.

A single curl command to the Claude API's Add Federation Rule Workspace endpoint (beta organization API) does it:

```bash
curl https://api.anthropic.com/v1/organizations/federation_rules/$FEDERATION_RULE_ID/workspaces \
    -H 'Content-Type: application/json' \
    -H 'anthropic-version: 2026-10-21' \
    -H "Authorization: Bearer $ANTHROPIC_API_KEY" \
    -d '{
          "workspace_id": "wrkspc_01AbCdEfGhJkLmNpQrStUvWx"
        }'
```

He sets `FEDERATION_RULE_ID` to his rule's ID and swaps in his own workspace's tagged ID. The variable name `ANTHROPIC_API_KEY` can mislead: the Bearer value has to be an OAuth access token with the `org:admin` scope, obtained from `ant auth login --scope org:admin` or from a workload identity federation rule. An Admin API key is not accepted.